Some errors in a multi-step workflow cannot be found by examining each step alone, because they appear only where one step hands its result to the next. Anthropic's Small Business plugin collects this class of defect in one place: problems that are absent from every individual skill and show up once a command is run from start to finish. The document that catalogs them is the chain-seams guide, stored at `small-business/shared/chain-seams.md` in the anthropics/knowledge-work-plugins repository on GitHub.